A lecturer preparing a research methods class needs a story showing that a messy result can beat the clean one a team hoped for.

She finds one in the Problem Inversion Strategies reference of Anthropic's Bio-Research plugin (scientific-problem-selection skill). Its steroid receptor example, drawn from lectures, illustrates Answer Seeking Question, the strategy of asking which question the data actually answers. The original question was "What is THE receptor for this steroid?" The steroid instead bound multiple receptors at different affinities, so there was no single receptor and the question could not be answered.

Inverting it produced a new question: how does a finite receptor pool sense infinite lipids? The answer was combinatorial sensing, in which each pattern is a unique "chord." The reference describes this outcome as more interesting than the intended finding.